**Unlisted tools in a connector's policy: allowed, blocked, or ask first?**

None of those is set by the organization. On Claude Desktop, a tool you don't list under **Tool policy** in a Claude for Government connector has no organization rule, so nothing in the policy blocks it or makes it ask first. When Claude uses the tool, the member's own choices decide whether Claude asks first, and those choices can include lasting approval.

If a tool is already listed and you want your rule taken off it, remove its row. Switching it off is different, because that blocks the tool. Switching on a tool without the **Widget tool** badge requires approval on every use.